**Code review: what's the point of passing an empty `&http.Client{}`?**

*A teammate added `option.WithHTTPClient(&http.Client{})` next to a long request timeout in our Anthropic Go SDK setup. It looks redundant, so can I delete it?*

Keep it if you need to wait more than 10 minutes for a response to begin. The SDK's default HTTP client gives up after 10 minutes without response headers. That applies to each attempt of every request to the Claude API, and a request timeout leaves it in place. Waiting longer takes both settings together:

```go
client := anthropic.NewClient(
	option.WithRequestTimeout(15*time.Minute),
	option.WithHTTPClient(&http.Client{}),
)
```

Remove the second line and the default client's 10-minute header wait applies again. For long Messages requests, streaming with `client.Messages.NewStreaming()` is the recommended route, since an idle connection can still drop.